`MessageCreateParams::builder()` starts a typed JSON request in the Claude Rust SDK. The pattern has four parts: derive `Debug`, `Deserialize` and `JsonSchema` on a struct, build the parameters, call `parse`, and read `parsed_output`. This is the Rust form of structured outputs, which make a response from Claude Opus 5.6 follow a schema.

```rust
#[derive(Debug, Deserialize, JsonSchema)]
struct ContactInfo {
    name: String,
    email: String,
}

let question = MessageParam::user("Extract the contact: John Smith (john@example.com)");
let params = MessageCreateParams::builder()
    .model(Model::ClaudeOpus5_6)
    .max_tokens(1024)
    .messages([question])
    .build();
let response = client.messages().parse::<ContactInfo>(params).await?;
println!("{:?}", response.parsed_output?);
```